After picking a file store backend for the Files API on a self-hosted Claude Managed Agents server, an operator identifies the location. An S3 bucket's name goes in `files.store.s3.bucket`. Its AWS Region is taken from `AWS_REGION` if that is set, and otherwise must be supplied through `files.store.s3.region` (`CMA_FILES__STORE__S3__REGION`). A `gcs` bucket's name goes in `files.store.gcs.bucket`. With `azure`, a storage account and a container are given by `files.store.azure.account` and `files.store.azure.container`. The `directory` backend uses a directory that already exists, with its path in `files.store.directory.path`.